The import from Claude for Government Web, often called the Web import, copies only what was in the web app into Claude Desktop. It does not bring the work you did in Claude Desktop itself. To move that work to a new computer, use the zip export instead, if your organization allows it. When you already ran the Web import on your old computer, the zip file also carries the chats and projects that came from the web app.